No `max_uses`, no `citations` and no `cache_control`, but also no need to add the tool: that combination describes web search in one Claude Platform product. Search there belongs to the agent toolset and is on unless changed from its default. The product is Claude Managed Agents. A developer who calls the Messages API has to put a `web_search` entry in `tools`, and settings such as `max_uses` go on that entry.